Steering which jobs go to which subagent, how many run simultaneously, which duties stay with the lead agent and which tasks are too minor to pass along is done in plain language. In Claude Managed Agents multiagent sessions (beta), those instructions go in the `system` prompt of the coordinator, the delegating agent. For instance, as an argument to `client.beta.agents.create()` in the Python SDK:

```python
system="Give each research source to a subagent, four at a time. Write the final summary yourself. Handle small single-step tasks directly."
```